**I need one design in several social formats. I assume the Canva plugin for Claude makes me resize it one platform at a time?**

No, it's a single step. The Canva plugin includes a resize skill that adapts a design for Facebook, Instagram and LinkedIn together. Its listing in the Claude plugin marketplace says the skill handles all major social platforms in parallel and uses exact pixel specifications. You make the request in ordinary language, and the listing offers this example: "Resize design DABcd1234ef for all social media platforms". The plugin has to be connected to the Canva MCP server for this to work.